`ant beta:sessions connect`, given a session ID, displays a self-hosted Claude Managed Agents session and its status in your terminal. The server's browser console shows the status too.

```bash
ant beta:sessions connect sesn_011CZkZAtmR3yMPDzynEDxu7
```

Check one of them before running a loop that sends a message and quits when a turn ends. If the session isn't idle yet, the finish of the earlier turn can stop the loop before the reply to your message comes.